Skiers complained that a resort's assistant described a lift as open on Saturday. On Monday the developer fetches the agent's note about lift status to check what it said then, and gets Monday's text every time.

This is expected for Claude Managed Agents memory stores, the beta feature that persists information across sessions. The live call `GET /v1/memory_stores/{memory_store_id}/memories/{memory_id}`, which is `client.beta.memory_stores.memories.retrieve()` in Python, always returns the latest version. Earlier text comes from the memory version endpoints, which expose the immutable snapshots created by each change. List the memory's versions with `client.beta.memory_stores.memory_versions.list()`, pick an ID, and fetch it:

```python
version = client.beta.memory_stores.memory_versions.retrieve(
    version_id,
    memory_store_id=store.id,
)
print(version.content)
```

Saturday's snapshot falls inside the 30 days for which each version is kept.